**Promoting someone did not give them more models**

A budget analyst told Marcus that she needed access to more models and more usage. Marcus, who owns the organization in Claude for Government, assumed that a more senior role would unlock both, and he was about to make her an Owner.

That would have changed the wrong setting. In a Claude for Government organization, two separate attributes describe each member. The role decides what the member can manage. The seat tier decides which models the member can use and how much they can use them.

The analyst's request is about models and volume, so Marcus should change her seat tier and leave her role alone. He would change a role only when someone needs to manage more, or less, of the organization. Both changes are made on the Users page of the organization admin portal.